**`@modelcontextprotocol/ext-apps`**

`@modelcontextprotocol/ext-apps` is the npm package of helpers for MCP Apps, interactive UIs built on Model Context Protocol tools and resources. It covers both halves of an app. Server-side helpers for registering tools and resources are imported from the `/server` subpath. On the client side it provides the `App` class, which handles communication between the UI and the host.

```typescript
// server side
import {
  registerAppTool,
  registerAppResource,
  RESOURCE_MIME_TYPE,
} from "@modelcontextprotocol/ext-apps/server";

// client side
import { App } from "@modelcontextprotocol/ext-apps";
```